**Q: Spending eval runs on the Claude model I'm leaving feels wasteful. Do those runs pay off anywhere else?**

They pay off twice. In a Claude cost search, the round-0 diagnostic (the workload profile taken before the model × effort grid is searched) runs one or two cheap cells on the old model at a different effort. Their first job is to show how sensitive the workload is to effort.

Their second job comes at the cost-plausibility screen, which decides which tiers stay in the grid. The screen projects each candidate tier's low-effort cell by multiplying that tier's token prices by a low-effort billing texture, meaning the token usage profile of the task at low effort. The old-model cells already bought that texture, so one small spend feeds both steps.